**Q: I remember customer-pays billing on Claude being an Opus-only preview. Still true?**

It isn't restricted to Opus. The feature is called Linked billing, part of Claude Platform OAuth, and it lets a customer's Claude organization pay for the Claude usage in your product. On the Claude API it's offered through the Messages API (`/v1/messages`) with beta status, and that beta covers all models. `claude-sonnet-5-6`, `claude-haiku-5-5`, and `claude-fable-5-2` are supported alongside `claude-opus-5-6`.

Two conditions still matter. Requests that send the `billing_policy` field need the `user-profiles-billing-2026-10-01` beta header. Also, requests that you bill to a customer run in your organization, so your own model access applies to them. Because this is a beta, endpoints, parameters, and behavior can change.